While drafting internal notes, a technical writer needs to list exactly what a Claude Code session can do to the browser page in the team's local chat test setup. Can it only post new messages, or can it also correct something it already said?

The fakechat plugin, a browser interface for testing the channel contract without an external service, provides two tools. The first, `reply`, sends a message to the browser UI. The second, `edit_message`, edits a previously sent message in place, so the existing message changes where it stands instead of a new one being posted. Her notes therefore need two entries: `reply` for sending and `edit_message` for revising. The `reply` entry can also mention its inputs, which are `text` plus the optional `reply_to` and `files`.